Anyone reading Claude Code's OpenTelemetry (OTel) metrics, events or spans gets four more fields from version 2.1.317 onward, named for the plan, the seat type, the provider and a custom base URL. Each carries the `anthropic.` prefix. Their exact names are `anthropic.plan`, `anthropic.seat_type`, `anthropic.provider` and `anthropic.custom_base_url`.